**Is the `sk-ant-oat01-` string the same credential as my Google ID token, and do they both last an hour?**

They are two separate tokens in Workload Identity Federation on Google Cloud. The first is the Google identity token, which your workload fetches from the metadata server. It expires after roughly 1 hour and serves as the input to the exchange.

The second is the Claude API access token. You obtain it by exchanging the Google token at `POST /v1/oauth/token`. A successful response contains `access_token`, which starts with `sk-ant-oat01-`, and `expires_in`, given in seconds. This is the token used to call the Claude API.

Read the access token's lifetime from `expires_in` rather than assuming an hour. Anthropic's example federation rule, for instance, sets `token_lifetime_seconds` to 600.